**The example litigation hold template in `/legal-response`**

The `/legal-response` skill in Anthropic's Legal Productivity Plugin includes an example litigation hold notice. It is marked privileged and confidential, tells the custodian to preserve all related documents and electronically stored information (ESI) effective immediately, forbids deleting, destroying, modifying or discarding potentially relevant materials, and asks for acknowledgment by a deadline. Variables appear in double braces, as do `{{requester_name}}` and `{{response_deadline}}` in the example for data subject requests. Selected lines:

```
Subject: LEGAL HOLD NOTICE - {{matter_name}} - Action Required

PRIVILEGED AND CONFIDENTIAL
ATTORNEY-CLIENT COMMUNICATION

Dear {{custodian_name}},

DO NOT delete, destroy, modify, or discard any potentially relevant materials.

Please acknowledge receipt of this notice by {{acknowledgment_deadline}}.
```